**We pass user profile IDs through Amazon Bedrock, and the customer linked their profile. Programs still do nothing. What's missing?**

Probably the cloud account link. On Amazon Bedrock, and on Claude Models on Google Cloud (Google managed), the end customer's profile link isn't enough. Your platform must also link the AWS accounts or Google Cloud projects that the requests come from. Without that, Anthropic has no way to match the IDs on those requests with the user profiles you created. As a result, a program that applies to a profile has no effect on traffic from the unlinked account or project. Linking can change an account's access and you can't undo it yourself, so talk to your Anthropic account team first if the account already has access of its own.